**I've been reading the PicPay plugin's listing on the Claude marketplace. Am I right that most of its card tools are about invoices rather than the cards themselves?**

Yes, judging by the names. The PicPay plugin on the Claude marketplace lists five card tools, and four of them have "invoice" in the identifier:

- `cards_list`
- `cards_invoices_list`
- `cards_invoice_get`
- `cards_invoice_summary_get`
- `cards_invoice_transactions_list`

Only `cards_list` refers to cards without mentioning invoices. The spelling differs slightly within the group: `cards_invoices_list` uses the plural "invoices", while the other three invoice tools use the singular "invoice". These five are among the 17 tools on PicPay's listing.